**Do I need a real AWS bucket to run the live tests for the Agent SDK's S3 session store example?**

No, a local MinIO server works. The reference S3 adapter for the Claude Agent SDK for TypeScript, which stores session transcripts in S3, has live tests gated on `SESSION_STORE_S3_*` environment variables. Start MinIO, create a bucket with the `minio/mc` image, and then run the tests from `examples/session-stores/s3`:

```bash
docker run -d -p 9000:9000 minio/minio server /data
docker run --rm --network host minio/mc \
  sh -c 'mc alias set local http://localhost:9000 minioadmin minioadmin && mc mb local/test'

cd examples/session-stores/s3
npm install
SESSION_STORE_S3_ENDPOINT=http://localhost:9000 \
SESSION_STORE_S3_BUCKET=test \
SESSION_STORE_S3_ACCESS_KEY=minioadmin \
SESSION_STORE_S3_SECRET_KEY=minioadmin \
  npm run test:live
```

The four variables supply the endpoint, bucket, access key and secret key. The adapter's unit tests use an in-process mock instead. It is reference code, not maintained for production.